**Will my memory carry over by itself?**

A former beta user who expects their memory to be transferred without any action on their part has the wrong expectation if that memory comes from Dispatch, the retired phone-to-computer feature of Claude Cowork. Moving it is the user's own choice, and nothing moves until they make that choice. The same condition covers Dispatch chats. A Claude support article on what happened to Dispatch explains how to keep both.